**Why Claude Desktop shows Restart required after a configuration write**

Users may launch Claude Desktop, see **Restart required**, click **Restart**, and find themselves signed out in standard Claude Desktop. Anyone signing in fresh also stays in the standard app, while sessions that were already open carry on until their next launch. This happens when the organization's configuration is no longer served, as if it had never been saved, which is the effect of writing `status` as `disabled` to the Admin API's `desktop_config` endpoint.